`chat_cowork_unified_metrics` is an optional object in rows from the beta Get Skill Usage endpoint (`GET /v1/organizations/analytics/skills`, Claude Enterprise plan). It reports skill use recorded while members had Chat and Cowork unified turned on, meaning Cowork's features inside claude.ai chat. `chat` covers chat conversations and `sessions` covers Cowork sessions:

```json
"chat_cowork_unified_metrics": {
  "chat": {
    "distinct_conversation_skill_used_count": 0
  },
  "sessions": {
    "distinct_session_skill_used_count": 0
  }
}
```

In date-range mode a count is null where it cannot be computed. The response omits the object where Chat and Cowork unified is not available.